Agents that run commands with the user's own access, with no sandbox around them, are what a Windows user gets when starting a full-screen Claude Security scan. The trust model in the plugin's SECURITY.md should be read before doing so, according to the warning in TUI.md. The command line reflects the situation: `--provider` is dropped on Windows and `--no-sandbox` is written in its place.

```
claude-security --tui --no-sandbox
```